# Troubleshooting: a beta organization method you expected is not in the Go SDK

**Symptom.** Code written against the Anthropic Go SDK tries to call a method under `client.Beta.Organization` that the service does not have. The beta services do not all share one method set, so check these cases.

**You tried to create or delete a plugin marketplace.** `client.Beta.Organization.PluginMarketplaces` has no New and no Delete, although `client.Beta.Organization.Plugins` has both. Its methods are Get, Update, List, ValidateArchive and ValidateRepository, under /v1/organizations/plugin_marketplaces.

**You looked for one validation method, or passed it a marketplace ID.** Validation is split into two methods, and each takes only the context and its parameters:

```go
m := client.Beta.Organization.PluginMarketplaces
archiveReport, err := m.ValidateArchive(ctx, archiveParams)
repoReport, err := m.ValidateRepository(ctx, repoParams)
```

Here `archiveParams` is `anthropic.BetaOrganizationPluginMarketplaceValidateArchiveParams` and `repoParams` is `anthropic.BetaOrganizationPluginMarketplaceValidateRepositoryParams`. The calls send POST to `validate_archive` and `validate_repository` beneath /v1/organizations/plugin_marketplaces. Both results have type `*anthropic.BetaPluginMarketplaceValidationReport`.

**You tried to add or remove a plugin share.** The Shares resource can only be listed. `client.Beta.Organization.Plugins.Shares.List(ctx, pluginID, params)`, with `anthropic.BetaOrganizationPluginShareListParams`, calls GET /v1/organizations/plugins/{plugin_id}/shares and returns `*pagination.PageCursor[anthropic.BetaPluginShare]`.

**You tried to change the permissions of an RBAC (role-based access control) role.** The Permissions resource has List and nothing else. `client.Beta.Organization.RBACRoles.Permissions.List(ctx, rbacRoleID, query)`, with `anthropic.BetaOrganizationRBACRolePermissionListParams`, calls GET /v1/organizations/rbac_roles/{rbac_role_id}/permissions and returns `*pagination.PageCursor[anthropic.BetaRBACRolePermission]`.